**Q: Is Claude just one option in a model picker at Hebbia, or is there more to it?**

There is more to it. Hebbia's Claude customer case study calls the relationship twofold. On the customer side, Hebbia offers Claude as a model choice, so users can select it for their analysis tasks. On the internal side, Hebbia uses Claude to build and power core features of the platform itself. One example of the internal role is meta-prompting, in which prompts are used to generate other prompts. The case study describes that technique as a cornerstone of Hebbia's approach.